A construction site's daily-report app has a single `removeParagraph` helper that clears text from the foreman's screen and from the stored conversation at once. When `claude-haiku-5-5` refuses partway through a report and another model rewrites the unfinished part, the developer reaches for that helper to get rid of the abandoned paragraph.

The helper does half too much. Under Resumable Messages (beta header `resumption-2026-10-08`), a refused turn can pass to another model, whose output follows a `fallback` block. That model begins again any refused text that had no tool result after it. The earlier copy then has two different fates: it leaves the display, and it remains in `messages`, since complete blocks are sent back to the Claude API as received.

The fix is a hide-only operation, such as a hidden flag kept in the app's own view state, that leaves the content blocks themselves alone.